**Decision guide: which scopes does an invite or group tool need in Claude Enterprise?**

Every Admin API call for a Claude Enterprise (claude.ai) organization is made with an Enterprise Admin API key, and a scope on that key decides which requests it may send. Start from what the tool does.

*The tool only reports on invitations.* Give it `read:members`. That scope covers `GET /v1/organizations/invites`, which lists invites newest first in the `pending`, `accepted` and `expired` states, and `GET /v1/organizations/invites/{invite_id}`, which fetches a single invite by its ID.

*The tool cancels invitations.* It needs `write:members` for `DELETE /v1/organizations/invites/{invite_id}`. The scope does not change what can be withdrawn: only a `pending` invite qualifies, and an `accepted` or `expired` one gets a 400.

*The tool shows the enterprise's groups.* `GET /v1/organizations/rbac_groups` needs `read:rbac_groups`. The result includes groups that an identity provider manages (`scim`).

*The tool sends invitations.* The answer for `POST /v1/organizations/invites` depends on the request body:

| `role` | `rbac_group_ids` | Scopes |
| --- | --- | --- |
| `user` | omitted or empty | `write:members` |
| `user` | non-empty | `write:members`, `write:rbac_groups` |
| `managed` | any | `write:members`, `write:rbac_groups` |

The optional `rbac_group_ids` field names groups, by IDs that start with `rbac_group_`, that the person is assigned to on accepting. It calls for the extra scope because placing someone in a group can hand them the permissions attached to that group's roles.

A tool that only reads has one more option. A key with the read-only `read:org_audit` scope can also call the invite and group `GET` endpoints above.